**IFTTT: searching apps, executing tasks and building Applets**

IFTTT's listing in the Claude marketplace names three things Claude can do for a user after the two are connected. Claude can search the user's apps for information. It can execute tasks on demand. It can also create or update Applets, which is the listing's term for the IFTTT items that Claude builds or changes on the user's behalf.